**`[Unsupported tool content removed]` in Claude Code**

```text
[Unsupported tool content removed]
```

This placeholder line marks a spot where Claude Code took out tool content that the Anthropic API doesn't accept. It appears where the removed content sat between two thinking blocks. The removal happens when Claude Code, v2.1.246 or later, is connected directly to the Anthropic API and loads or previews a saved session. Seeing the line calls for no action, since the session carries on without that content.